A front-end contractor has inherited a browser video app from another team. Her first question is how the picture gets onto the screen, and which approach is running if nobody changed a setting.

The Zoom Video SDK for Web has multiple rendering options, which the partner-built Zoom plugin's reference lists as four: WebRTC mode (direct streaming), WebAssembly mode, canvas rendering and video element rendering. WebAssembly mode is the default.

To see whether the earlier team switched to WebRTC mode, she can look at the `init()` call, where it is enabled by an option:

```javascript
await client.init('en-US', 'Global', {
  patchJsMedia: true,
  webrtc: true
});
```

The reference describes WebRTC mode as direct peer-to-peer streaming, with up to 1080p HD video and improved performance for direct streaming.